Iterating on new features, debugging issues and onboarding new engineers were the uses Anthropic named for syncing a team's repositories with Claude. Early Enterprise plan users could do this in beta as of September 10, 2024, while broader availability was something Anthropic planned for later in 2024. The feature, aimed at engineering teams, was the native GitHub integration introduced with the Claude Enterprise plan.